A travel itinerary app lets Claude revise trip notes stored as text files. The developer's code looks only at the first item in each reply and finds a sentence like "Let me take a look", missing the actual file request.

With the text editor tool (`str_replace_based_edit_tool`), a Messages API response can hold a text block followed by a `tool_use` block, which is the request to run a file command. The fix in the Python SDK is to loop over `response.content` and check each block's type:

```python
for content in response.content:
    if content.type == "tool_use":
        result = handle_editor_tool(content)

        tool_result = {
            "type": "tool_result",
            "tool_use_id": content.id,
            "content": result,
        }
```

Here `handle_editor_tool` is the developer's own function that carries out `view`, `str_replace`, `create` or `insert` and returns the outcome. The `tool_result` reuses `content.id` as its `tool_use_id` and goes back to Claude in a `user` message.